**Keeping slow conversations from losing their work**

Users sometimes return to a session after ten days, and an outage might add three more. On a Kubernetes install of self-hosted Claude Managed Agents, a retention period of 13 days or fewer would put those sessions at risk. A deleted volume means the returning session gets a sandbox holding new clones of its repositories and none of its other `/workspace` files. Add the longest wait for a message to the longest outage, then set a larger number of days in `dispatcher.retentionDays`.